Retry, or change who is signed in? When refreshing a linked AWS account, Google Cloud project, or Azure subscription doesn't link a Claude Platform organization, the wording in the Verification Portal settles that choice. An admin sign-in to that organization, or a request to Anthropic support, answers the message containing “already managed under another Verification Portal profile”. Another click on **Refresh** after a few minutes answers “No Claude Platform organization was found for this account”, provided that the organization is new.